**Four minutes or five?**

About 4 minutes is the time allowed for an MCP tool call, and it stretches to about 5 when the MCP server keeps streaming its response. About 5 minutes is also the allowance for `bash`. Running these calls from a script doesn't alter the figures. Every limit keeps its value except the time limit for a call that becomes an MCP Task, when async tools (beta) are used in Claude Managed Agents.